**Reference: checked, unchecked, and always refused content under Claude's label blocking**

With sensitivity label blocking on (beta for Claude Enterprise plans), the Microsoft 365 connector treats content differently by type. A blocked label here means a Microsoft Purview label on your organization's list.

| Content | Treatment |
|---|---|
| Word, Excel, and PowerPoint files, PDFs, MP4 videos | Checked against the list |
| OneNote, Loop, Whiteboard items | Always refused while the list has a label |
| Text files, images, archives, email messages saved as files | Not checked |
| Files within a folder that Claude moves, copies, or deletes | Not checked |
| Attached images, text files, emails, and cloud links | Covered only by the label on the email itself |
| Teams messages, meeting transcripts, calendar events, SharePoint pages and lists | Not checked |
| Linked or embedded content in a document | Not checked; only the document's own label counts |
| New files and emails that Claude creates | Not checked |

One meeting can therefore produce two outcomes. An invitation email with a blocked label is blocked, yet the same invitation can be read as a calendar event.

Refusals also reach beyond the list. Claude blocks a file or email when it can't work out the label. For files, check for encryption, password protection, or damage, and confirm that the required SharePoint and Purview settings are on. Any label that Microsoft reports on a file, whether or not it's on your list, prevents Claude from replacing that file's content.